Writing a manual agentic loop, in which your code calls the Claude API, runs the tools and sends the results back, is what Anthropic's tool runner documentation recommends in three cases: human-in-the-loop approval, custom logging and conditional execution. Outside such exceptions, the SDK tool runner (beta), which automates that cycle, is the default for custom-tool agents on the Messages API. Async tools form a separate exception, as the runner doesn't support them.